**Null values and provenance in clinical-note-extract**

The clinical-note-extract skill, in the healthcare plugin of Anthropic's anthropics/healthcare GitHub repository, takes clinical notes and a schema, meaning a list of variables to extract, and returns a structured record for each note. Step 2, called Extract, aims to produce one entry per schema variable, and every value that is not null must be backed by a verbatim span, a piece of text copied exactly from the note.

The requirement follows from a principle that the skill has Claude restate to itself, not to the user, before reading: "the note is the only source of truth." Clinical knowledge from training is not admissible. A medically wrong statement in the note is extracted as written, and a detail that the note leaves out is `null` even when Claude "knows" it.

Since each variable gets an entry, the skill separates two kinds of null. When a scan of the note turns up no candidate text at all, the entry has no span:

```json
{"name": "...", "value": null, "null_reason": "not_mentioned"}
```

When the note does address the variable but the text is unreadable, redacted or ambiguous, the value is still null, and the unclear text is kept in `span`:

```json
{"name": "...", "value": null, "span": "<the unclear text>", "null_reason": "mentioned_unclear"}
```

The `null_reason` field therefore tells a reader whether the note was silent on a variable or said something that could not be read with confidence.